`managedMcpServers` connections in third-party (3P) Claude Desktop deployments stopped following HTTP redirects in v2.9939.2 (2026-09-24). The change also covered MCP servers that come from organization plugins. A server whose URL redirects reports a configuration error. Administrators need to enter the server's final address, not a URL that forwards to it.